When an access token for MCP tunnels is revoked, Anthropic's Compliance API logs the event in the feed returned by `GET /v1/compliance/activities`. The entry always includes the string `token_id`. A human-readable label may also appear in `token_name`, which repeats whatever the administrator called the token when creating it. That label is optional and nullable, so code reading the feed can't count on it. The activity type for such a revocation is `tunnel_token_revoked`, and a request can filter for it:

```
GET /v1/compliance/activities?activity_types[]=tunnel_token_revoked
```